# How to Audit History Handling Before Moving to Claude Mythos 5.2

Claude Mythos 5.2 has preserved thinking, so requests that return thinking blocks to it get a prefix check. The check verifies that the content before each block (`system`, `tools`, and earlier messages) is what it was when the block was produced. Audit each place where your Claude API integration touches history.

1. **Find edits to `system` and `tools`.** No edit is too small: one altered word in a tool description counts. Build both once per conversation and reuse that copy.

2. **Find edits to earlier messages.** Flag code that rewrites, inserts, reorders, or deletes a past message of any role. Include code that cleans up text placed ahead of a thinking block in the same message.

3. **Check how thinking blocks are filtered.** The blocks you send have to form an unbroken run. Suppose Claude produced blocks A, B, C, and D. Sending B, C, D passes this rule, as does A, B, C, or none. Sending A, C, D fails, because C no longer follows B.

4. **Separate your edits from the API's.** The check looks at what you sent. Context editing and compaction at a token threshold affect only what Claude reads, so they need no fix. If you use on-demand compaction, review it separately, since kept thinking stays valid there under its own conditions.

5. **Know what still matters after a threshold compaction block.** The API compares `system`, `tools`, and the messages from that block onward. If you use async tools, leave intact any tool call that was still running at the block, along with that call's last result before the block, because the API compares those as well.